Nothing checks a call to the agent toolset or to a custom tool in the Claude Managed Agents API (beta) unless you configure a permission policy. Both kinds of tool start from the default named `always_allow`. For the agent toolset, whose type is `agent_toolset_20260401`, that default takes effect when you skip the optional `default_config` field, and the toolset is still enabled. Do not assume the same result on Amazon Bedrock, where an agent toolset sent without a policy is given `auto` instead, falling back to `always_ask` where `auto` isn't available.